A Claude API request with a JSON output schema can fail during schema compilation, at a point when the model has not yet run. Sending the request again later is the remedy. Code that uses structured outputs should be ready to do so for two status codes that the API can return at this stage: 429 and 529.